The Claude Files API, which lets Messages requests reference uploaded files by `file_id`, supports seven Opus models: `claude-opus-5-6`, `claude-opus-5-5`, `claude-opus-5`, `claude-opus-4-8`, `claude-opus-4-7`, `claude-opus-4-6` and `claude-opus-4-5-20251101`. Its Sonnet support consists of `claude-sonnet-5-6`, `claude-sonnet-5-5`, `claude-sonnet-5` and `claude-sonnet-4-6`. Among Haiku models it supports `claude-haiku-5-5` and `claude-haiku-4-5-20251001`. In each case, a file reference requires that the model support the file's type.